A documented parameter in a Claude API request loses to an extra parameter of the same name when both are set through the Anthropic Python SDK. Untrusted data placed in an extra parameter could therefore replace a value that your code set on purpose, and for security reasons this mechanism is for trusted input data only. The request options that behave this way, and that carry undocumented or additional parameters, are `extra_body`, `extra_headers`, and `extra_query`.